**A domain with accented letters worked in my Messages API web search filter. Why does Managed Agents reject it?**

The two products treat non-ASCII domains differently. On the Messages API server tools, Unicode entries in a domain filter are accepted, although they are recommended against. Claude Managed Agents (beta) is stricter: every entry in `allowed_domains` or `blocked_domains` for `web_search` and `web_fetch` has to be ASCII. The permitted characters are ASCII letters, digits, hyphens, underscores, and dots.

For an internationalized domain name, list its Punycode form, the ASCII encoding that uses the `xn--` prefix. Submitting the Unicode spelling breaks a format rule, and the API responds with a 400 `invalid_request_error` that names the list and the domain's zero-based position.